Acknowledging, stopping and sending a heartbeat for a self-hosted work item are separate beta calls in the Anthropic Rust SDK. The acknowledgement goes to `POST /v1/environments/{environment_id}/work/{work_id}/ack` through `ack(WorkAckParams)`, and the stop request goes to `POST /v1/environments/{environment_id}/work/{work_id}/stop` through `stop(WorkStopParams)`; both yield `BetaSelfHostedWork`. The heartbeat goes to `POST /v1/environments/{environment_id}/work/{work_id}/heartbeat` through `heartbeat(WorkHeartbeatParams)` and yields `BetaSelfHostedWorkHeartbeatResponse` instead. Rust code reaches all three on `client.beta().environments().work()`.

```rust
// params is a WorkHeartbeatParams
client.beta().environments().work().heartbeat(params).await
```